Writing setup notes for a parking-garage app's internal tooling, Priya hits a question she cannot answer: why does reading Anthropic's tamper-evident record of Access Transparency events take the same permission as reading the events themselves?

The record is the Access Transparency transparency log, a beta feature of the Compliance API for eligible customers. One of its endpoints, `GET /v1/compliance/transparency_log/tile/entries/{index}`, serves entry bundles, which are runs of consecutive log entries. Those entries are event plaintext, namely the canonical bytes of each Access Transparency event. Because the log exposes that content, every transparency log endpoint requires the Activity Feed's scope, including the ones that return only hashes or proofs. Priya's notes can say that the tool uses the same Compliance API key and scope the team already uses for the Activity Feed.